**Q: First time deploying anything like this. What should I have ready before I set up Claude apps gateway on Google Cloud?**

You need a GCP project with billing enabled and permission to create the deployment's resources. On your own machine, install Docker and the `gcloud` CLI, and authenticate the CLI with `gcloud auth login`. Get access in Model Garden to the Claude models you need. Choose a TLS hostname for the gateway, typically an internal DNS name pointing at the load balancer. With Google Workspace as the identity provider, you also need an OAuth 2.0 web-application client. The GKE track adds `kubectl` and a GKE cluster on the gateway's VPC.

Set the project and region once:

```bash
export PROJECT_ID=<your-project>
export REGION=us-east5
gcloud config set project "$PROJECT_ID"
```